# Worked example: five files, four commands in Claude Code

A developer starts Claude Code v2.1.309 at a monorepo root with `--add-dir ../cli`. No personal or enterprise skills use these names. The relevant files are skills (folders with a `SKILL.md`) and one older-format command file:

```text
.claude/skills/deploy/SKILL.md
.claude/commands/deploy.md
apps/web/.claude/skills/deploy/SKILL.md
.claude/skills/verify/SKILL.md
../cli/.claude/skills/verify/SKILL.md
```

Add the `../cli` file and three files are named `deploy` while two are named `verify`. Claude has already read a file in `apps/web/` with the sandbox off, so the nested skill in that subdirectory is loaded.

**`/deploy`.** A skill beats a same-named file in `.claude/commands/`, so `deploy.md` is out. The root skill runs. Claude Code additionally lists the directory-qualified variants for Claude, instructing it to invoke the one whose directory contains the files it is working on. If the task concerns `apps/web/`, the nested skill still applies.

**`/apps/web:deploy`.** This runs the nested skill by itself. Sharing a name with the root skill doesn't remove it, and its description identifies the directory it is for.

**`/verify`.** The project's skill keeps the plain name.

**`/cli:verify`.** The skill from `../cli` clashes with a project skill, so it gets a prefix, and the `/` menu lists it that way. The same prefixing happens when the clash is with an enterprise skill, a personal skill or a skill in a directory added earlier. Running a skill as `/<prefix>:<skill-name>` requires v2.1.309 or later, which this session meets.